**Q: What goes in the Claude Tag `model` setting, and what happens if nobody has filled it in?**

The `model` setting is a string that says which model Claude uses, and it holds either a model identifier or the name of a model line. It appears under `settings` in the `anthropic_beta_claude_tag_slack_workspaces` data source of the Anthropic Terraform provider (public beta). Several settings levels can set it, such as the organization's Slack defaults and an individual workspace, and the nearest level that sets it decides. When no level sets `model`, Claude uses the product's default model. The `sources.model` attribute names the settings level that the value comes from.